**Grading sheet for a Claude Fable 5.1 compaction summary**

Client-side compaction means that your own code asks the model to condense a long conversation so the work can carry on in a fresh context window. The recommended instruction for Claude Fable 5.1 opens like this:

```text
Summarize the transcript inside <summary></summary> tags. Include relevant information in the summary such that this conversation will be continued by a new context window without needing to redo work or be reprovided with relevant constraints or context.
```

To judge a summary, read it next to the original transcript and mark each of the six items the instruction asks the model to preserve.

| # | Question | Passes when |
|---|---|---|
| 1 | Are the problems recorded? | Each difficulty appears with how it was handled or resolved. |
| 2 | Are the alternatives recorded? | Options raised, tried, or set aside appear with the reasons. |
| 3 | Are the commitments intact? | Requests, decisions, agreements, exclusions, preferences, constraints, and boundaries are stated exactly. |
| 4 | Is the present position clear? | What is covered, settled, or completed is identified precisely. |
| 5 | Are loose ends listed? | Open, unresolved, promised, and expected items are all there. |
| 6 | Did fragile details survive? | Names, numbers, dates, exact wording, links, and references are unchanged. |

One further check compares how the two speakers were treated. The user's statements, requests, and shared material should stay near the user's own phrasing. The model's explanations and reasoning may be cut down to what they concluded or produced, on the condition that nothing in rows 1 through 6 disappears.

Do not mark a summary down for length that comes from those six rows. The instruction asks for completeness on them even at the cost of length, and for brevity everywhere else.